**Preserving environment-read tracing options during customization in Java**

Passing an options object to an Anthropic Java SDK client raises a question: how do the OpenTelemetry options read by `fromEnv()` survive? They are kept by starting from them and editing a builder made from them. Below, only the content mode is set in code.

```java
var envOptions = OpenTelemetryOptions.fromEnv();
var client = AnthropicOkHttpClient.builder()
    .fromEnv()
    .openTelemetry(envOptions.toBuilder()
        .traces(envOptions.traces().toBuilder()
            .contentMode(OpenTelemetryContentMode.CONTENT)
            .build())
        .build())
    .build();
```

The starting call is `OpenTelemetryOptions.fromEnv()`, followed by `toBuilder()`.